Code that streams a Claude Managed Agents (beta) session's events may have to answer "allow" or "deny" for a paused tool call. In C# the reply is a `BetaManagedAgentsUserToolConfirmationEventParams`. A person or the application's own rule decides; deny when nobody is watching the run, and never allow every paused call. Such pauses can occur under the `auto` policy, which the agent toolset gets from `DefaultConfig = new() { PermissionPolicy = new BetaManagedAgentsAutoPolicy() }`.

```csharp
var events = client.Beta.Sessions.Events;
Task Send(BetaManagedAgentsEventParams e) => events.Send(session.ID, new() { Events = [e] });
Task Confirm(string id, bool allowed) =>
    Send(new BetaManagedAgentsUserToolConfirmationEventParams { ToolUseID = id, Result = allowed ? "allow" : "deny" });
```